`MessageCreateParamsContainer` is a type in the Claude Messages API that holds a container identifier for reuse across requests. It is a union with two accepted forms, a `ContainerParams` object and a plain string, so a developer can supply either one. The API reference writes the definition as follows:

```
MessageCreateParamsContainer = ContainerParams or string
```